Moving an image-analysis workload for Claude can surface three constraints at once. Images referenced by URL or by a Files API `file_id` have to become base64 data in the request body. Every image has to stay within 5 MB, and that figure refers to the base64-encoded form. The request as a whole faces a lower total size as well. These constraints describe Claude vision on Amazon Bedrock and on Amazon Bedrock (bedrock-runtime), where the feature is nonetheless stable.